**It's been several minutes and the proxy on my Compose-based Claude Enterprise MCP tunnel still hasn't logged a reload since setup added a CA. Keep waiting?**

No, the wait is 2 minutes. While switching to a certificate authority (CA) that setup added, you rerun `docker compose logs --since 1h mcp-proxy` from the deployment directory and look for `TLS certificate reloaded` with a time after setup ran. When that line is still missing after 2 minutes, create the proxy and tunnel client containers again to serve the new certificate. Do this only if the earlier `openssl verify` check, which confirms that `data/ca.crt` signed `data/tls.crt`, printed `OK`. Without that result, stop and revoke nothing.